**Q: Since a closed matter is archived, its name should be free again. I can reuse the same slug for a new matter in privacy-legal, right?**

Not through the `new` subcommand. In the matter-workspace skill of the privacy-legal plugin, part of Anthropic's claude-for-legal repository, `/privacy-legal:matter-workspace new <slug>` first confirms that the slug is not already present in either `matters/<slug>/` or `matters/_archived/<slug>/`. Archived matters count in that check, and if the slug is reused, the skill has Claude ask the user to pick a different one. A slug is the matter's short identifier and folder name, written in lowercase with hyphens. The skill's examples are `acme-msa-2026`, `zenith-renewal` and `vendor-xyz-nda`.